**I review MCP proposals for security impact. Does SEP-2149 have any?**

Not directly. SEP-2149, "MCP Group Governance and Charter Template," is a Process SEP for the Model Context Protocol (MCP), created 2025-01-15 and now Final, and it states that it has no direct security implications. Its subject is governance rules and a standard charter template for Working Groups and Interest Groups.

The SEP does note an indirect benefit. Clear authority delegation and clear decision processes support security by ensuring that decisions are made at appropriate levels with proper accountability. Its example authority table shows the idea: additive spec changes need Working Group consensus followed by Core Maintainer approval, and breaking or fundamental changes need wider review on top of that.